# Approval and routing: the two halves of end customer ZDR

Zero data retention (ZDR) for a vendor's end customer on Claude's Covered Models depends on two separate actions when end customers apply to Anthropic directly. Anthropic decides who is approved. The vendor decides which workspace carries each request: the one with ZDR or the one with 30-day retention.

Anthropic's half is visible in the end customer's user profile on the Claude API:

```json
{
  "programs": {
    "efs": {
      "features": {
        "data_retention_exemption": {
          "status": "active"
        }
      }
    }
  }
}
```

That value, `active`, is the sole condition under which the vendor may move traffic to the workspace with ZDR. A different value or an absent status leaves every request from that end customer on 30-day retention.

The two halves can fall out of step in either direction.

**Approved but not yet moved.** An end customer has no ZDR until the vendor sends its requests through the workspace with ZDR. Vendors should state this plainly to the end customer. The move is also partial for an end customer that serves Claude to customers of its own: internal use goes to the workspace with ZDR, while the other requests remain where retention is 30 days.

**Moved but no longer approved.** Approval can be withdrawn by Anthropic. A request that keeps flowing through the wrong workspace returns no error, so successful responses say nothing about whether routing is correct. The vendor closes this gap by reading each end customer's status on a schedule and returning requests to the workspace with 30-day retention once the status stops being `active`.